**Mapping a credential creation to a Slack channel**

*Q: How do I tell which Slack channel and workspace a new Claude Code agent proxy credential relates to? And why is the enterprise ID blank in mine?*

When present, the optional `authorization_basis` object on the `ccr_agent_proxy_credential_created` activity (Compliance API, `GET /v1/compliance/activities`) names the Slack location that the credential's agent proxy profile is bound to:

- `slack_channel_id`: the channel, e.g. "C01ABC...".
- `slack_team_id`: the workspace, e.g. "T01ABC...".
- `slack_enterprise_id`: the Slack Enterprise Grid organization containing the workspace, e.g. "E01ABC...".

A blank `slack_enterprise_id` is normal: it is empty when the workspace does not belong to an Enterprise Grid organization. The whole object is absent on system-initiated operations and on credentials created via a provisioning link.